**Nowhere in my config is there a URL, just a project and a workspace. How does the SDK know where to send requests for Claude Models on Google Cloud (Anthropic managed)?**

It builds the address itself. When you set no base URL, the SDK client (`AnthropicGoogleCloud` in Python, in beta) derives one from your project, location and workspace ID. The environment variable for setting your own is `ANTHROPIC_GOOGLE_CLOUD_BASE_URL`.

There are two possible base URLs, and the latest client version chooses between them request by request. Most endpoints get the URL ending in `workspaces/{workspace}/invoke`. Routes under `/v1/organizations/`, `/v1/user_profiles` and `/v1/compliance/` get the one ending in `claudeOrganization/invoke`. That automatic choice applies when the base URL is unset and you run the latest version of the client.